# Troubleshooting the Zoom Video SDK for Web: Symptom, Cause, Fix

These four problems and their fixes come from the Video SDK for Web reference in the Zoom plugin, a partner-built Claude plugin in anthropics/knowledge-work-plugins.

**The media stream is `undefined`.** The stream is the object on which video and audio are started. `client.getMediaStream()` works only once `await client.join(...)` has finished, and asking for it earlier is a common mistake that yields `undefined`.

```javascript
await client.join(topic, signature, userName, password);
const stream = client.getMediaStream();
```

**`ZoomVideo` is missing after loading the CDN script.** Without a bundler, the CDN build exposes the global `WebVideoSDK` instead. Its `.default` property must be used: `const ZoomVideo = WebVideoSDK.default;`.

**`WebVideoSDK` is not yet defined in a module script.** With `<script type="module">` and the CDN build, the SDK may still be loading when the module runs. The fix is to await a polling helper before calling `createClient()`. It checks at 100 ms intervals and rejects with 'SDK failed to load' once the timeout, 10000 ms by default, has passed.

```javascript
function waitForSDK(timeout = 10000) {
  return new Promise((resolve, reject) => {
    if (typeof WebVideoSDK !== 'undefined') {
      resolve();
      return;
    }
    const start = Date.now();
    const check = setInterval(() => {
      if (typeof WebVideoSDK !== 'undefined') {
        clearInterval(check);
        resolve();
      } else if (Date.now() - start > timeout) {
        clearInterval(check);
        reject(new Error('SDK failed to load'));
      }
    }, 100);
  });
}

await waitForSDK();
```

**HD video is unavailable.** HD depends on SharedArrayBuffer being present in the browser. Test it with `typeof SharedArrayBuffer === 'function'`. When that expression is false, COOP/COEP headers need to be enabled.